Amara's desktop client showed an incomplete tool list after she connected it to a second server. While testing against her first server she had seen batches of 50 items, so she wrote a rule: a batch with fewer than 50 items must be the last one. The new server sends smaller batches, and her client stopped after the first.

Her rule breaks a requirement of pagination in the Model Context Protocol (MCP). In specification version 2026-07-28, page size is determined by the server, and clients MUST NOT assume a fixed page size. The number of items in a `tools/list` response is therefore the wrong signal. Amara should look at `nextCursor`, the token a server includes when more results exist. If it is present, her client requests the next page with it; if it is missing, the client SHOULD treat that as the end of results.